**`/scroll-speed` and `CLAUDE_CODE_SCROLL_SPEED` in Claude Code**

The `/scroll-speed` command raises the number of lines that each mouse wheel notch moves in Claude Code's fullscreen rendering, and it saves the value. The `CLAUDE_CODE_SCROLL_SPEED` environment variable is another way to set the speed. Both matter because in fullscreen rendering Claude Code scrolls the conversation itself instead of leaving scrolling to the terminal. In the JetBrains IDE terminal, Claude Code applies its own scroll handling, and neither the command nor the variable takes effect.